**My Compliance API key is limited to one organization and is now returning sign-in activity. Separately, my loop stops when a page comes back shorter than `limit`. Is either a problem?**

The new activity is intended. In a change announced December 8, 2026, Compliance API keys restricted to one organization read more of the Activity Feed: sign-ins, sign-outs, and changes to the parent organization's security settings. It reaches parent organizations gradually. Keys for the parent organization return the same activities as before.

Your loop does need a fix. A page can hold fewer than `limit` activities, so a short page doesn't signal the end. Keep paging until `has_more` is `false`.